**Which repositories a project can work on**

A repository hosted on GitLab, Bitbucket, or GitHub Enterprise Server doesn't meet the requirements for code work in a Claude Code project, because the code has to live on github.com. Hosting alone isn't enough. The GitHub account you connected must be able to push to the repository, so read-only access falls short, and the repository needs the Claude GitHub App installed. These conditions are the GitHub prerequisite for Projects, a public beta feature, and they matter only for projects that work on code.